Reviews of Mei's study assistant app keep repeating one complaint: it writes well, but it cannot search for anything, read a student's files or work with other apps. As product lead of a small team, she wants the assistant to do more without designing every integration from scratch.

Supporting the Model Context Protocol (MCP) addresses this. MCP is an open-source standard for connecting AI applications to external systems. For AI applications or agents, it gives access to an ecosystem of data sources, tools and apps, which enhances their capabilities and improves the end-user experience. Mei's engineers would build the assistant as an MCP client, which is an application that connects to MCP servers, the components that expose data and tools. Data sources in MCP include things like local files and databases, and tools include things like search engines and calculators.